Before building a weekly report on who has asked for a connector, a platform administrator at a logistics company must decide which key the report job should hold. The company is on Claude Enterprise.

The report will call List Connector Request Requesters, an endpoint of the beta Connectors API that lists the members who asked for one directory connector. It accepts either of two kinds of credential:

- an Admin API key with the `read:connectors` scope or the `read:org_audit` scope
- a Compliance Access Key with the `read:compliance_org_data` scope

A scope is a named permission attached to the key. The second option has a condition: `read:compliance_org_data` is accepted only while the Compliance API is enabled. The administrator picks an Admin API key with `read:connectors`, which carries no such condition, and sends the header `anthropic-beta: ce-connectors-2026-09-16` on each call. Organizations with HIPAA readiness enabled cannot use the Connectors API.